# Questions and answers: what can be built with Claude's memory and context management?

**What are the two features?**
The memory tool (`memory_20250818`) lets Claude save what it learns for future conversations. Context editing manages context automatically, so that long sessions remain manageable. The Claude Cookbook notebook on these features, published May 22, 2025, listed Claude Opus 4.1 (`claude-opus-4-1`) and Claude Sonnet 4.6 (`claude-sonnet-4-6`) as supported models alongside its use cases.

**What does a customer support bot gain?**
It can remember common issues and how they were solved, and it can learn the preferences and communication style of its users. Its interactions also become material for a product knowledge base.

**Is there a use in research work?**
Yes. A research assistant can keep a bibliography and track its sources, link insights from separate research threads, and add to its knowledge of a topic session after session.

**What about data analysis?**
A data analysis helper can store the analysis techniques that work well and remember the patterns and anomalies in a dataset. Over time it builds insights specific to the domain.

**How do these agents cope when one session runs long?**
Context editing handles that. It offers two strategies: tool use clearing for old tool results, and thinking management for extended thinking blocks, which requires thinking to be enabled. Triggers and retention policies are configurable, so the developer can tune context editing for each kind of agent.